**What's the difference between `plugin_errors` and `plugin_warnings` in a marketplace validation report?**

They separate plugins that would be skipped from plugins that have warnings. In the report from Validate Plugin Marketplace Archive (`POST /v1/organizations/plugin_marketplaces/validate_archive`, part of the Plugins API for Claude Enterprise organizations), `plugin_errors` has one entry for each plugin that a synchronization into claude.ai would skip entirely. `plugin_warnings` has one entry for each plugin with warnings; an entry holds `name` and a `warnings` array.

Both arrays are keyed by the plugin's name as `marketplace.json` declares it, so you can match an entry to its plugin by that name. A skipped plugin makes the report's `valid` field false, while warnings never do.